ADF, the document format behind Confluence Cloud's `atlas_doc_format` body, uses the same node types as Jira descriptions. The confluence-api skill in Anthropic's claude-tag-plugins repository gives examples of those nodes: `doc`, `paragraph`, `heading`, `bulletList`, `codeBlock`, `table` and `panel`, among others. Since the node types match, the skill notes that content can round-trip between Confluence and Jira.